A hobbyist has written a small server that has to touch the user's own machine, and he wants friends without Node or Python to install it. While writing the bundle's manifest, he wonders which schema version the instructions follow and where the schema itself lives.

The `build-mcpb` skill in Anthropic's mcp-server-dev plugin packages a local stdio server with its runtime as an MCPB bundle. Its reference `build-mcpb/references/manifest-schema.md` documents MCPB manifest schema v0.4, a pin that the plugin's `versions.md` lists as last verified in 2026-03. The schema file is `schemas/mcpb-manifest-v0.4.schema.json` on the main branch of the `anthropics/mcpb` GitHub repository, and its raw address is:

```
https://raw.githubusercontent.com/anthropics/mcpb/main/schemas/mcpb-manifest-v0.4.schema.json
```

Since the plugin counts the schema version as version-sensitive, the 2026-03 date tells him when the v0.4 claim was last confirmed.